**Test plan: integration checks for a travel-booking agent on Claude Sonnet 5.6**

*Target:* `claude-sonnet-5-6` on the Claude API. *Goal:* catch request patterns that can produce a 400 error before the agent ships.

**Check 1: the flight-search step.** The agent currently compels the model to call its search tool on the first turn. This is forced tool use, a setting that Claude Sonnet 5.6 can reject with a 400, in the same group as sampling parameters and prefill. Run the step against the model and record the status code. The check passes only when the request we intend to ship succeeds.

**Check 2: the itinerary formatter.** It writes the first characters of Claude's reply itself, a technique called prefill. Because prefill can return a 400 on Claude Sonnet 5.6, capture the outgoing request and flag any reply that has been started by our code.

**Check 3: the history trimmer.** On long trips it rewrites old turns to shorten them, and the agent returns the model's thinking blocks (the parts of earlier responses that carry its thinking) with each call. Edited earlier turns combined with returned thinking blocks can trigger a 400 on Claude Sonnet 5.6. Test a conversation long enough to activate the trimmer, and have the author read https://platform.claude.com/docs/en/build-with-claude/preserved-thinking ("Preserved thinking") for the reason before changing it.

**Check 4: hard-coded limits.** Our configuration assumes a 1M-token context window and 128K output tokens, which match Claude Sonnet 5.6. The Models API lets a program ask for a model's limits and capabilities, so the suite should query it and compare the results with the configuration. Its reference is https://platform.claude.com/docs/en/api/models/list.